**Q: What does Anthropic's binder-gauntlet skill check for each designed binder?**

The binder-gauntlet skill, in Anthropic's anthropics/life-sciences GitHub repository, splits its checks on de novo designed protein binders into two parts. Part A is a binding-validation gauntlet of eleven checks, run per design unless noted:

- A1: out-of-objective re-prediction and pose agreement
- A2: monomer refold
- A3: controls
- A4: consensus rule
- A5: function/epitope test by superposition
- A6: specificity and cross-reactivity panel
- A7: binding-dead control mutants
- A8: self-association
- A9: native context
- A10: pose persistence
- A11: physics-lite interface metrics

Part B is a developability profile of ten items, B1–B10, which runs on CPU for each design. It spans chemical liabilities, charge, hydrophobic surface, aggregation, protease exposure, stability proxies, designability, format, immunogenicity and the list of what must go to the lab regardless.